**Briefing: the Spotify Ads API plugin in the Claude marketplace**

Spotify Ads API is a plugin in the Claude plugin marketplace, listed at claude.com/marketplace/plugins/spotify-ads-api. It manages Spotify ad campaigns, audiences, measurement, account access, assets and reporting with natural language and OAuth. According to its listing, a user can create campaigns, ad sets and ads, pull reports and handle OAuth, all through conversation.

**Developer tier.** The listing shows the tier "Verified". In the Claude marketplace, verified plugins come from developers whose identity Anthropic has verified.

**Contents.** The listing names these parts:

- Spotify Ads API Reference
- account-admin
- ads
- assets
- audiences
- build-campaign
- spotify-ads-request-builder, which is an agent
- PreToolUse, an entry described as "Runs before a tool call"

**The reference skill.** The first item, Spotify Ads API Reference, is a skill, and its description says when it should be used by quoting the kinds of request that call for it. Among the quoted requests are "call the Spotify Ads API", "create a Spotify ad campaign", "manage Spotify ads", "pull Spotify ad reports", "set up ad sets or ads" and "upload ad assets". These phrases range from general API calls through campaign creation and ad management to reporting and the upload of creative material.